**Why the agent's shell can use `ant`'s routes**

In claude-quickstarts' openshell-policy reference, the routes of the `claude_managed_agents` rule are open to the agent's shell and not only to `ant`. A test explains it: with only `/usr/bin/bash` permitted, curl got through as a child or grandchild of bash, but not on its own, under just `sh`, or once bash had `exec`ed it, which `bash -c 'curl ...'` does for a lone command. The logged `require_binary_identity:true` does not change this. Proofs of containment remain valid because candidate and boundary interpret `binaries` identically. The cause is ancestor matching in NVIDIA OpenShell 0.1.2's binary rules.